**Permissions in the Claude Agent SDK**

Permissions are the Claude Agent SDK mechanism for locking down an agent's tool access. They matter because an SDK agent runs an autonomous loop: Claude requests tool calls, the SDK executes them, and results feed back to Claude without control returning to the application's code. A developer who needs tighter control over what the agent can do uses permissions to restrict its access to tools.